To record who wrote a Claude Code plugin and where its code lives, a manifest can give `author` as an object with `name`, `email` and `url`, and `repository` as an object with a `type` such as "git" and a `url`. Those shapes appear, together with `name`, `version`, `description`, `homepage`, `license` and a `keywords` array, in the sample `plugin.json` for enterprise-devops, part of the advanced example in plugin-dev's plugin-structure skill in Anthropic's anthropics/claude-plugins-official repository.

```json
"homepage": "https://docs.company.com/plugins/devops",
"license": "Apache-2.0",
"keywords": ["devops", "ci-cd", "kubernetes", "terraform", "automation", "infrastructure", "deployment", "monitoring"]
```